What happens after a case memo scaffold is finished is the lawyer's choice, made from options laid out at the end. Drafting the X, escalating, getting more facts, watching and waiting, and something else are the five defaults, and Claude is instructed to adapt them to the memo just produced rather than treat them as fixed. This closing menu is the next-steps decision tree, which `/legal-clinic:memo` takes from the `## Outputs` heading of CLAUDE.md in the legal-clinic plugin of Anthropic's claude-for-legal GitHub repository.